**SEP-973: status and authorship**

SEP-973 is a Standards Track proposal for the Model Context Protocol (MCP) titled "Expose additional metadata for Implementations, Resources, Tools and Prompts." @jesselumarie is its author, its creation date is 2025-07-15, and its status is Final. A finalized proposal is kept as a historical record of the design as it was accepted, so protocol changes made after finalization do not appear in SEP-973. The authoritative requirements are in the current MCP specification and its changelog.